**SSH and WSL sessions in Claude Desktop's Code tab**

SSH and WSL sessions in Code received two changes in Claude Desktop v2.110.0, dated 2026-09-15. First, they were changed to keep running when left idle in the background instead of being stopped. Second, the release fixed a stall of up to 10 minutes that followed each reply while the desktop app was closed or the computer was asleep.